**Q: Is everything Oak publishes reachable through Claude? And if not, where's the rest?**

Not quite everything is. A small amount of Oak National Academy's content is not available through the Oak connector for Claude, and the reason Oak gives is copyright and licensing restrictions. For the full library, Oak directs users to its site, thenational.academy. The connector still offers a lot: Oak's marketplace listing describes thousands of sequenced curricula and teaching resources for England's national curriculum, across 17 subjects and Key Stages 1 to 4. If something seems to be missing in Claude, thenational.academy is the place to look.